A property manager's maintenance app forwards tenants' phone photos to Claude at full size, and the monthly bill is climbing faster than the ticket count. The developer suspects the pictures.

On the Claude API, images are tokenized by pixel area, at roughly one token per 28×28 patch, so cost follows resolution rather than information content. The fix is to shrink each photo before sending it, down to the minimum resolution the task actually needs.

The Claude Cookbook guide "Cost Optimization on the Claude API", published August 9, 2026, measured the effect on a car damage photo with the token counting endpoint, which reports a request's input tokens without running inference. At its native 2048x1536, the request came to 4,088 tokens. Downscaled to 960x720, it came to 928 tokens. A 1280×720 limit is a safe default that caps every image at about 1,200 tokens.